**Q: Can I point at one paragraph and have Claude fix it from inside the doc, instead of describing it in chat?**

Yes, use a comment. In Claude Docs, you select text and leave a comment for your collaborators. To ask Claude for an edit, mention @Claude in that comment. Claude replies in the comment thread, makes the change, and explains what it did and why.

For instance, select a long paragraph and comment, "@Claude, cut this to three sentences." Claude acts with the permissions of the person who asked, so the edit is limited to what you're allowed to do yourself. Expect comments in the other direction too: while drafting, Claude leaves its own comments to explain its choices or ask you a question.